**`AnthropicRolesNameTheirPurpose`**

`AnthropicRolesNameTheirPurpose` allows `sts:SetSourceIdentity` in the trust policy of the transcripts and review roles, which the Amazon S3 Terraform setup file for Enterprise Frontier Safeguards (EFS) creates. The caller has to belong to Anthropic's AWS organization, fit the role's caller pattern, not be a role under a path, and choose a source identity that the role lists.

```hcl
StringEquals = {
  "aws:PrincipalOrgID" = local.anthropic_aws_organization_id
  "sts:SourceIdentity" = each.value.source_identities
}
```

This statement does not check `sts:ExternalId`.